**Code review: one Python pager for every Compliance API directory list**

The pull request adds a shared helper, written with Python's `requests` library:

```python
def list_all(url, params):
    rows = []
    while True:
        body = requests.get(url, headers=HEADERS, params=params).json()
        rows += body["data"]
        if not body["data"]:
            return rows
        params = {"page": body["next_page"]}
```

`HEADERS` carries the Compliance Access Key in `x-api-key` and `anthropic-version: 2026-10-21`.

**Approved: sharing the helper.** The lists of roles, groups and group members accept the same `limit` and `page` parameters as the organization users endpoint, and all return `data`, `has_more` and `next_page`.

**Blocking: the stop condition.** The helper will also call `/v1/compliance/organizations/{org_uuid}/user_preferences` (beta, Claude Enterprise organizations only). There, an empty or short page can be followed by more results. The loop must run until `next_page` is `null`, the point where `has_more` is also `false`.

**Blocking: dropped filters.** The last line discards the original parameters. User preferences has two filters: `include_unset=true`, which expands the default list (members with a value set and not withheld) to all current members, and `user_ids[]`, which narrows either list to as many as 10 users. Later pages must carry the same values for both, or the API answers 400 Bad Request.

**Minor: page size.** User preferences defaults to 20 results and allows at most 100, so callers should keep `limit` within that cap.

```python
def list_all(url, params):
    rows, query = [], dict(params)
    while True:
        response = requests.get(url, headers=HEADERS, params=query)
        response.raise_for_status()
        body = response.json()
        rows += body["data"]
        if body["next_page"] is None:
            return rows
        query = {**params, "page": body["next_page"]}
```